Marta, a finance analyst, asks Claude in her team's Slack channel to pull figures from the company's AWS account, and it works. That evening she asks the same thing in a one-to-one direct message, and Claude can't reach the account.

The AWS link is a federated connection, part of Federated agent access in Claude Tag, which covers gateways, AWS roles, Google Cloud identities, and authorization servers. Federated connections are available to Claude in Slack channels, where Claude acts under the organization's agent identity. Marta has connected her Claude account, so her one-to-one direct messages run on her own claude.ai account, and federated connections aren't available there.

She should make the request in the Slack channel where it worked. That channel also depends on an Anthropic-hosted environment, since Claude can't use federated connections in a self-hosted one.